To give a person a copy of the personal data held about them, a response letter sets out each data category with where it came from, its purpose and how long it is retained. It encloses the data along with a note on secure delivery (a password-protected archive or an expiring secure link, for example), lists or links to the processors the data is shared with, and points to further rights like deletion, correction or portability. Anthropic's claude-for-legal privacy-legal plugin provides this layout as the access-request response template in its dsar-response skill.